1080p is the image resolution that internal testing found to balance performance and cost well when a model operates a computer. The finding applies to computer use with Claude Opus 4.8, supported through `computer_toolset_20260801` and `computer_20251124`. Other sizes also work, since the capability functions across resolutions, but there is an upper bound: Claude Opus 4.8 computer use goes up to 2576px / 3.75MP.